**Q: I'm writing the signature verification for a gateway that Claude Tag calls through federated agent access. Where do the keys come from, and what should happen with a key ID I haven't seen?**

Fetch the signing keys from the JSON Web Key Set (JWKS) named in this configuration document:

```
https://identity.anthropic.com/agents/.well-known/openid-configuration
```

Accept the ES256 algorithm only. Pick the key by the token's `kid`, its key ID. If a token arrives with a `kid` that isn't among the keys you hold, fetch the JWKS again before you reject the token, and reject it only if the key is still unknown. Signing keys are one of the standard checks whose misconfiguration can make a gateway answer 401 or 403 to every request from Claude.